Containing AI agents has become a reason to code in remote environments, which earlier served mainly to contain intellectual property (IP). More mature AI coding teams were making this shift, according to Anthropic Deputy CISO Jason Clinton. He connects it to a lasting rule for the coding stage of the software development lifecycle: feed each vulnerability discovery back into the instructions that shape Claude's generated code, and restrict agent access and blast radius with hard boundaries where appropriate. That restriction is named the Principle of Least Agency in his July 21, 2026 article, "How Anthropic secures its AI-native software development lifecycle."